Saved logins in Claude, a beta feature rolling out gradually to US users on Pro, Max, and Ultra plans, let Claude sign in to websites for you in its browser. The password part of a saved login expires 90 days after you last saved it, whether the login is set to "Ask every time" or "Always allow." Once expired, the password can't be used, and Anthropic deletes it from its database. The site and its username don't expire automatically; they stay in your list until you remove the login.